Engagement and adoption data from the Claude Enterprise Analytics API (user activity, summaries, projects, skills, and connectors) is served as a snapshot of the single date you specify. The API has data for dates on or after January 1, 2026. A day's snapshot is typically ready by about 13:00–13:30 UTC on the following day. Before that point, the most recent available day is usually 2 days before the current UTC date.